A quiz app answers a flood of science questions while players wait, and each answer can be verified against a key. The developer runs Claude Opus 5.5 and wants something far cheaper.

Claude Haiku 5.5 fits this profile: it suits high-volume and latency-sensitive work whose outputs can be checked. On the GPQA Diamond benchmark, at its default effort of `medium` (effort trades cost against intelligence), Haiku 5.5 scored 85% accuracy. Claude Opus 5.5 and Claude Sonnet 5.5 each scored 91%. Per correct answer, Haiku 5.5 cost about a twentieth of what Opus 5.5 cost and about a tenth of what Sonnet 5.5 cost.

The developer should run a sample of real quiz questions through Haiku 5.5, grade them with the answer key, and compare cost per correct answer with the Opus 5.5 figure, counting the wrong answers in the spend.